**A vision call whose only import is `anthropic`**

No HTTP client and no `base64` module appear in the Python program below, yet Claude Opus 5.6 (`claude-opus-5-6`) receives an image. The picture already has a web address, so the code hands that address to the Messages API and does no fetching or encoding of its own. What makes this possible is the `url` source type of the image block.

```python
import anthropic

source = {
    "type": "url",
    "url": "https://platform.claude.com/docs/images/vision-example.jpg",
}
message = anthropic.Anthropic().messages.create(
    model="claude-opus-5-6",
    max_tokens=1024,
    messages=[{"role": "user", "content": [
        {"type": "image", "source": source},
        {"type": "text", "text": "What is in the above image?"},
    ]}],
)
```